One dict goes in and one string comes out: that is the signature Claude's Python code sees for each of your tools that permits a code execution caller. The string is the `tool_result` text that the developer returns. Because these are async functions, Claude can launch several at once with `asyncio.gather`.

```python
texts = await asyncio.gather(*[query_database({"sql": q}) for q in queries])
```

The Claude API exposes tools in this form for programmatic tool calling, with `code_execution_20260120` or later.